# Worked example: asking Claude to classify mail in the Claude Agent SDK email-agent demo

A user of the email-agent demo (anthropics/claude-agent-sdk-demos) wants messages from one supplier labeled by topic. Keyword matching handles that poorly, so the listener, a TypeScript script that runs on each `email_received` event, hands the judgment to Claude with `context.callAgent<T>(options)`. This method sends a prompt and returns a structured response described by a schema.

```typescript
interface ResultType {
  category: string;
}

export async function handler(email: Email, context: ListenerContext): Promise<void> {
  if (!email.from.includes("supplier@example.com")) return;

  const result = await context.callAgent<ResultType>({
    prompt: `Give a one-word category for this email: ${email.subject}\n${email.body}`,
    schema: {
      type: "object",
      properties: {
        category: { type: "string" }
      },
      required: ["category"]
    },
    model: "haiku"
  });

  await context.addLabel(email.messageId, result.category);
}
```

The options have three parts. `prompt` carries the instruction along with the email content, `schema` is an object schema with `properties` and `required`, and `model` accepts `"haiku"`, `"sonnet"` or `"opus"`.

The sender check comes first on purpose. The demo's guidance is to filter early with an early return, to keep filters precise enough to avoid false positives, to hold handler logic under 1 second, and to test handlers thoroughly, with the most attention on filtering.

After the result arrives, any other `ListenerContext` method can act on it. Here `addLabel(emailId, label)` applies a Gmail label, and `removeLabel(emailId, label)` would take one off. The handler could instead call `starEmail(emailId)` or `unstarEmail(emailId)`, `markAsRead(emailId)` or `markAsUnread(emailId)`, `archiveEmail(emailId)`, or `notify(message, options)` to show the user a message. The email ID is supplied as `email.messageId`.